**How a message entered the helper decides its fate**

Two messages in the same refused turn of a Claude message thread (beta) can end up differently. One passed directly to the call is taken back by the SDK thread helper. One that was given at helper creation, or added beforehand without sending, remains staged and is included in the next turn's create request. The method that stages messages this way is `thread.append(...)`, written `thread.Append(...)` in C# and Go and `$thread->append(...)` in PHP. To get rid of a staged message that provoked the refusal, begin a new thread from the helper's params minus that message.